`--release-idle-session-min` is an option of Claude Code's self-hosted runner that governs the release of idle sessions. Claude Code 2.1.349 widened it to also release a session that waits at a nested subagent's permission prompt. The change comes with a piece of advice in Anthropic's changelog: save uncommitted changes in a `post-session` hook.